**`Marketplace "claude-plugins-official" not found`**

`Marketplace "claude-plugins-official" not found` is one of the errors that Claude Code can report when installing the skill-creator plugin, which runs evals on skills. The remedy is to add the marketplace and then retry the install. Enter both commands at the Claude Code prompt, in this order:

```text
/plugin marketplace add anthropics/claude-plugins-official
/plugin install skill-creator@claude-plugins-official
```